The IT lead at an architecture-software firm, Femi, manages company laptops centrally. He would like the Claude Code login screen on those laptops to stop showing the Console sign-in that creates no API key, since a wiki note telling people to avoid it gets ignored.

Claude Code's `forceLoginOrgUUID` setting does this. Femi uses his device management tooling to deploy it in managed settings on each developer's machine, set to the firm's Claude Console organization ID, which is shown at platform.claude.com/settings/organization. Claude Code then stops offering the keyless sign-in.

The order of steps matters. Each developer must have a role that can create API keys before the deployment, because afterward a developer without that role can't sign in to Console at `/login`. Developers can also still use an Anthropic profile they already have or create with `ant auth login`.